# Reference: the eight sections of a Legal Builder Hub profile

The Legal Builder Hub is the plugin in Anthropic's claude-for-legal repository for finding and installing community legal skills. Its `customize` skill instructs Claude to present the user's profile as a grouped map, with the current value of each group summarized in one line. The eight groups are these.

**Company / who you are.** This covers name, industry, jurisdictions, stage and practice setting. These values are shared, so edits go to `~/.claude/plugins/config/claude-for-legal/company-profile.md`, and Claude is told to point out that all 12 plugins are affected.

**Your practice profile.** It names the practice areas in scope, which the hub uses to recommend community skills.

**Installed starter pack.** Here the profile records which plugins and skills were installed via the hub, and the install source.

**Watched registries.** These are the GitHub repositories or URLs from which the hub pulls community skills.

**Update preferences.** Three settings sit here. Check cadence is daily, weekly or on demand. The notification channel is Slack or in-session. Updates either apply automatically or wait for a prompt.

**QA strictness.** The level is lenient, middle or strict, and it determines how aggressively the `/skills-qa` check flags issues on a candidate skill before install. The section also records which failure-mode checks are switched on.

**Skill install defaults.** The install scope is user or project, and a second setting decides whether `/skills-qa` runs automatically ahead of an install.

**Integrations.** The last group shows the status of Slack and document storage, along with fallbacks.